**Q: I see both `WebSearchTool20260318` and `WebSearchTool20250305` in the Claude C# SDK. Should I always take the newer one?**

The choice depends on your model and platform. `WebSearchTool20260318` is a web search variant with dynamic filtering, meant for Claude 4.6 and later models, Fable and Mythos included:

```csharp
Tools = [new ToolUnion(new WebSearchTool20260318())],
```

Use `WebSearchTool20250305()` instead in any of three cases: an older model, Vertex, or a Foundry deployment hosted on Azure. The platform cases stand on their own, so a recent model on Vertex still takes the 20250305 class:

```csharp
Tools = [new ToolUnion(new WebSearchTool20250305())],
```

Web search is a non-beta feature in the C# SDK, which places it on the `client.Messages.*` path rather than `client.Beta.Messages.*`.